**Record first, then replace: storing a setup token in Kubernetes**

A wrong credential may be sitting where a Helm-deployed Claude Enterprise MCP tunnel expects its setup token, so write down which credential it is before overwriting anything. Then paste the new token at the prompt that these commands show:

```bash
kubectl -n mcp-tunnel delete secret tunnel-setup --ignore-not-found
(
  printf 'Setup token: '; read -rs TOKEN; echo
  [ -n "$TOKEN" ] && printf %s "$TOKEN" |
    kubectl -n mcp-tunnel create secret generic tunnel-setup \
      --from-file=setup-token=/dev/stdin
)
```

An install with another name uses it instead of `mcp-tunnel`, and a research preview tunnel must be on release 3.0.0 or newer. On Docker Compose, setup prompts directly and nothing is stored this way. Once `kubectl` prints `secret/tunnel-setup created`, the token lives in the `tunnel-setup` Secret under the key `setup-token`.